**The spend limit report says one of our engineers has `"amount": "50000"` with `"currency": "USD"`. Did someone really give them a $50,000 limit?**

No, that row describes a $500 limit. In the Claude API's List Effective Spend Limits response (`GET /v1/organizations/spend_limits/effective`, Claude Enterprise organizations only), `amount` is expressed in the minor unit of the currency, which means cents for USD. It arrives as a non-negative integer decimal string, so `"50000"` is 50,000 cents.

The `currency` field is the ISO 4217 code of your organization's billing currency. It sets the unit for both `amount` and `period_to_date_spend`, so those two values are directly comparable within a row. Convert from the minor unit of that currency before showing either figure to people.